`getMediaStream()` in the Zoom Video SDK for Web returns the media stream, the object that carries the video, audio and screen share methods. It is called on the client, which is a singleton: repeated `createClient()` calls return the same instance. The partner-built Zoom plugin's architecture guide warns never to call `getMediaStream()` before `join()` completes, since the stream is available only after the join.

```javascript
// CORRECT - get stream after join
await client.join(...);
const stream = client.getMediaStream();
```